At an architecture studio, the IT lead notices that files made from Claude artifacts keep turning up in outside design tools. She would like to see how that handoff happens and how common it is before she writes a how-to guide for new staff.

The Compliance API activity `claude_artifact_sent_to_partner` (`ClaudeArtifactSentToPartner`) covers it. It records that a member sent an export of an artifact to a partner application through "Send to …" on the artifact. A partner is a third-party application listed in Claude's connector directory. In such a send, a file exported from the artifact is made available over a temporary link for the chosen partner to fetch.

```http
GET /v1/compliance/activities?activity_types[]=claude_artifact_sent_to_partner
```

Each result marks one send, whether or not the partner retrieved the file. A page can hold fewer than `limit` activities, so she keeps paging until `has_more` is `false`.